Sofia built an MCP server for her library's catalog. Her Claude Code mod treats a lookup tool as if it could change data, while Read and Grep calls pass through as harmless, and she can't see why.

Her mod's `tool.check` hook, which runs when Claude Code decides whether a tool call may run, relies on `e.isReadOnly` (Claude Code v2.1.304 or later). Tools report this differently. Read, Grep, Glob, and WebSearch are among the tools that report every call as read-only. A Bash call is read-only when the command passes Claude Code's built-in read-only command check. An MCP tool call is read-only when the server sets the tool's `readOnlyHint` annotation to `true`.

Sofia's fix is on the server: set `readOnlyHint` to `true` for the lookup tool. Because the field is the tool's own report, her hook shouldn't approve calls on it alone.